A hotel group with a Claude Enterprise tenant keeps a hand-edited spreadsheet of who belongs to which Claude organization and how each is configured. A developer wants to replace it with a synced inventory and send configuration alerts to the group's security tooling.

The Claude Compliance API supplies this data. It enumerates linked organizations, members, roles, and directory groups, and it reads each organization's effective settings, meaning those in force. With a key that covers the parent organization, the top-level container that centralizes identity, the directory endpoints return data from every linked claude.ai and Claude Console organization. Directory and settings calls take a Compliance Access Key with the relevant scope.

For alerts, the Compliance API can also get changes on the Security posture page into a SIEM (security information and event management system) and other security tools.